**How to Build a Zoom Video SDK Session on Android**

The Zoom plugin for Claude, a partner-built plugin in Anthropic's knowledge-work-plugins repository, lays out what to prepare and what to build for an Android app on the Zoom Video SDK.

*Before starting*

Four prerequisites are named by the plugin's Android Video SDK skill:

- Android Studio, with a supported Gradle/AGP stack
- the Video SDK Android package, `mobilertc.aar`
- a backend token endpoint that generates the Video SDK JWT
- a permissions flow for the camera and microphone, including runtime handling

*The primary implementation path*

1. Have the backend generate a short-lived Video SDK token, using the Video SDK Key/Secret.
2. In the Android app, initialize the SDK, then join a session by `sessionName` plus the token.
3. Bind SDK events to UI state. These events include users joining and leaving, along with video, audio and share changes.
4. Start and stop media explicitly from the app, and clean up SDK resources when leaving the session.

*A rule that applies to step 1*

Session authentication in the Video SDK is token-based, and the server generates the token. The skill instructs developers to keep both token generation and the handling of the key and secret on the server side only. The Android app therefore joins with a token produced by the backend and does not create one itself.